**I'm new to the Anthropic Python SDK codebase and my file now has a long stack of imports, one module per generated type. Is there a tidier convention?**

There is. The CLAUDE.md guide in anthropics/anthropic-sdk-python says to check first whether a parent package already re-exports the names. `types/` and `types/beta/` re-export almost every generated model and param, so a deep import such as this one is usually unnecessary:

```python
from ...types.beta.beta_stop_reason import BetaStopReason
```

Group the names from the parent package instead:

```python
from ...types.beta import BetaMessage, BetaStopReason
```

Two cases still call for a deep import: a name the parent doesn't export, such as `ParsedBetaMessage`, and a situation where importing the parent would create a cycle.